**Q: Our admin wants to clean up the old connect token on our Claude Enterprise MCP tunnel today, but the new one isn't rolled out until next week. OK?**

Ask them to hold off. A tunnel can hold several connect tokens at once, and several certificate authorities (CAs) too, so the old credential can stay in place while you roll out its successor. For planned rotation, the order is to deploy the new token or CA first and revoke the old one second.

When the rollout is done, an Owner or Primary Owner opens the tunnel's page from **Organization settings > Tunnels** in claude.ai and picks **Revoke** in the old token's three-dot menu. CAs have the same menu. If the token leaked, that is a different case: respond to the leak before anything else.